The eSankhyiki portal is the channel, and the Government of India's Ministry of Statistics and Programme Implementation is the direct origin, of the data behind one Claude marketplace listing for Indian statistics. This account of the data's origin is the listing's own claim, and it applies to all of the data offered. The listing goes by the ministry's abbreviation, MoSPI.